**The Advantage Solutions store-routing model**

The Advantage Solutions store-routing model is a dynamic model that one member of the company's retail merchandising team built in Claude Code as a weekend project. Anthropic's case study reports that it was used in client pitches. It was also being piloted to engage current clients and sharpen their retail execution strategy, and Advantage was turning the prototype into a deployable solution.